Unfinished turns don't simply vanish when a self-hosted Claude Managed Agents database is restored from a backup. Each unfinished agent turn runs again after the restore. Because the turn executes a second time, the tool calls in it can repeat. This rerun is one of three effects a restore has on agents' work, alongside the loss of uncopied `/workspace` files from sessions created since the backup and of Files API outputs written after it.